`multiagent.coordinator.agents` is a read-only list in `anthropic_beta_agent`, the data source that retrieves a Claude Managed Agents agent in the Anthropic Terraform provider (public beta). It lists the agents a coordinator may spawn as session threads. An entry takes one of two forms, `advisor` or `agent`. The `advisor` form carries a single string, `model`, which holds the advisor model id. The `agent` form carries an `id` (String) and a `version` (Number). All of these fields are read-only.

```
multiagent.coordinator.agents.advisor   model (String)
multiagent.coordinator.agents.agent     id (String), version (Number)
```